A risk analyst at a pension fund is comparing a bond her fund might buy against one it already holds. She needs the basic price and rate-sensitivity figures for both and wants to know whether an automated relative value run will fetch them.

The pricing step of `/analyze-bond-rv`, a command in the LSEG Financial Analytics Plugin, covers this. It tells Claude to call the `bond_price` tool with the bond identifier or identifiers and to extract the clean and dirty price, the yield, duration, convexity, DV01 and the currency. When the user has supplied a benchmark bond, Claude prices that bond as well. If she names her existing holding as the benchmark, both bonds are priced. The extracted currency is useful right away, because the command's next step fetches the risk-free yield curve for the bond's currency.